# Pull request: reject targets our browser use executor cannot act on

**Scope.** Python executor for Claude's browser use tool (`browser_toolset_20260801`), that is, the code that runs member calls in our browser.

**Background.** Members that act on a location receive a `target` object. A `RefTarget` names an element, as in `{"type": "ref", "ref": "ref_2"}`. A `CoordinateTarget` has `"type": "coordinate"` plus integer `x` and `y` in viewport pixels. Parameters listed as `Target` allow either.

**Change.**

```python
REF_ONLY = {"scroll_to", "form_input", "file_upload"}
COORD_ONLY = {"scroll", "mouse_move", "left_mouse_down",
              "left_mouse_up", "left_click_drag"}

def check_target(name, target, tab_refs):
    if name in REF_ONLY and target["type"] != "ref":
        raise ValueError(f"{name} needs an element reference")
    if name in COORD_ONLY and target["type"] != "coordinate":
        raise ValueError(f"{name} needs a coordinate")
    if target["type"] == "ref" and target["ref"] not in tab_refs:
        raise ValueError(
            f"{target['ref']} is stale or not found on the current page. "
            "Re-read the page to get fresh references."
        )
```

**Notes for reviewers.**

- `hover`, `left_click`, `right_click`, `middle_click`, `double_click` and `triple_click` appear in neither set, because they accept both shapes.
- `left_click_drag` has two locations, `from` and `target`. Both are coordinates, so the caller checks each.
- `tab_refs` is our per-tab map of live references. A reference is scoped to the tab that produced it and expires when that tab navigates or its DOM changes materially, so entries are dropped at those points.
- The last check has to live here, since the API cannot tell that a reference is stale or unknown. Our dispatcher prefixes `Error: ` and sets `is_error: true`, which yields `Error: ref_3 is stale or not found on the current page. Re-read the page to get fresh references.` With that result, `claude-sonnet-5-5`, the model we run, reads the page again.